# Three structured outputs of the Corporate Counsel Plugin compared

Among the commands of the Corporate Counsel Plugin (`corporate-legal`, from Anthropic's claude-for-legal repository), three produce tables or trackers, and they serve different purposes.

| | `/corporate-legal:tabular-review` | `/corporate-legal:integration-management` | `/corporate-legal:entity-compliance` |
|---|---|---|---|
| Module | M&A | M&A | Entity Management |
| Subject | A document set | Post-closing integration | Filing deadlines by entity and state |
| Structure | One row per document, one column per data point | Workplan phased at Day 1/30/90/180 | Compliance calendar tracker in YAML |
| Output | `.xlsx`, `.csv` or markdown | Weekly status reports | CSV export |

Tabular review measures documents against a typed column schema and cites every cell to the document it came from. Its results feed the material-contract-schedule skill.

Integration management adds a Required Consents tracker carrying the purchase agreement's deadlines, along with contract assignment at scale. The contracts can come from a repository or from a manual list.

Entity compliance offers five operations: init, report, update, audit and export. It can run a health audit and ingest CT Corp reports.

Where trackers live depends on the environment. The prerequisites in the plugin's README explain that integrations with Slack, Google Drive, SharePoint, Box, Intralinks or Datasite need MCP servers, the connectors to those services, set up in `.mcp.json` at the repo or user level, and that these are not bundled with the plugin. Skills and agents check at runtime what is available. Without the servers, tracker files are written to disk rather than read from a connected repository, and drafts are saved locally.